A team building an accounting reconciliation tool keeps its agent's how-to instructions in the same GitHub repository as the application code. Whenever someone edits those instructions, a developer has to upload the new copy by hand, and the step is easy to forget.

Claude Managed Agents can load skills from the codebase instead of requiring an upload. In Managed Agents, a persisted agent configuration is run through sessions, and each session gets its own container as a workspace. Skills placed in the GitHub repository's root `.claude/skills` directory are discovered at session start.

The team therefore moves its skills into `.claude/skills` at the top level of the repository. Two details matter here: the location is the repository's root, and discovery happens when the session starts. With this arrangement, the separate upload step is no longer needed for those skills.